Ingrid administers developer tooling at a logistics company. She wants to give Claude Code company-wide instructions, but teams already have their own, and some developers keep personal ones. She fears that whichever file loads last will erase the rest.

That doesn't happen with CLAUDE.md, the markdown file of persistent instructions for Claude. It can live at three scopes:

- **Organization:** as managed policy, which is Ingrid's option
- **User:** `~/.claude/CLAUDE.md`
- **Project:** `./CLAUDE.md` or `./.claude/CLAUDE.md`

Claude Code concatenates every CLAUDE.md file it discovers into context, and none overrides another. The order runs from the broadest scope to the most specific. A developer who has personal notes and works in a repository with a project file gets Ingrid's instructions and both of those files in context together.